`autoModeEnabled` in Claude Desktop on 3P has wider effects once Claude Code's built-in safety check ends. Where Auto mode is allowed, other modes can then also send session details, such as folder paths and a user name, to the provider for browser actions. If a needed check in Auto mode gets no result, Code asks the user or refuses the action, while the Claude tab and scheduled tasks refuse. Even with the key at `false`, the provider then checks the Claude tab's Manual shell commands, except on older Bedrock models and on gateways with server-side checks off.